Validation, refinement and decision-making, rather than repetitive rework, are what people end up doing once an agentic tool prepares the draft, in the view of Thomson Reuters CTO Joel Hron. He said the human role "moves up the stack" instead of disappearing, and that his company sees the change mainly as a move in where judgment is spent, not as replacement. Hron was speaking about Thomson Reuters' pilot of Anthropic's Cowork.